**After the sync, a session still has to be started**

Defining an agent and an environment in files does not launch any work. A Managed Agents session is created per task, using the IDs of those resources, by an SDK call or a CLI command like the one below. Credentials and uploaded files likewise have no place in the file-based sync. All three are left unmanaged by the Anthropic CLI's `ant apply`.

```sh
ant beta:sessions create --agent "$AGENT_ID" --environment-id "$ENV_ID" --title "Task"
```